A technical writer at a manufacturing firm keeps a long annual report and wants a small tool that finds the passages relevant to a colleague's question. At present she answers these questions by scrolling and copying paragraphs by hand.

What she needs is RAG (retrieval-augmented generation), a technique that retrieves relevant text so it can be used in generating a response. The Claude Academy course "Claude with Google Cloud's Vertex AI" builds a basic RAG flow in Python in five steps:

1. Chunk the text by section.
2. Generate an embedding, a numerical vector that captures meaning, for each chunk.
3. Store the embeddings in a vector database.
4. Generate an embedding for the user's query.
5. Search the vector database for the most relevant chunks.

The first three steps prepare her report, and the last two handle a colleague's question.